**`permissions.disableAutoMode` in Claude Code managed settings**

`permissions.disableAutoMode` is the setting that administrators use to turn off Claude Code's auto mode for an organization. Auto mode lets Claude execute without routine permission prompts, and on Team and Enterprise plans it is available by default. To switch it off, an administrator sets the value `"disable"` in managed settings:

```json
{
  "permissions": {
    "disableAutoMode": "disable"
  }
}
```